Two volunteers maintain the PHP booking site for a community theater. Their files are formatted inconsistently, and neither is sure what types some variables hold. They are considering a plugin for Claude Code and want to know whether formatting and type help come included.

With the PHP LSP plugin, they do. Its listing in the Claude marketplace says it provides hover information, code formatting, syntax highlighting and advanced type support out of the box. These come from Intelephense, the PHP language server that the plugin integrates into Claude Code. For the theater site, code formatting addresses the uneven files, while hover information and type support address the questions about variables.

There is one prerequisite to handle alongside the plugin, a global install of Intelephense:

```
npm install -g intelephense
```